**What visibly changes in the stream when I flip `eager_input_streaming` to `true` on a Claude API tool? I'd expect a spray of tiny broken word pieces.**

Timing changes the most. Suppose the tool has a large parameter holding a long poem. Under standard buffered streaming, the API buffers and validates the value, so nothing arrives for that parameter until Claude has finished generating it. With the field set to `true`, which is fine-grained tool streaming, fragments flow from the moment Claude starts the parameter. The pieces aren't tiny, either: they are typically longer, with fewer breaks in the middle of a word.

Two caveats apply. The fragments are unvalidated, so the JSON can be partial or invalid, and a strict tool's input can still come in larger parts or all at once at the end of the call.